OAuth secrets and campaign keys for a Zoom Contact Center integration should stay out of client-side source control. The advice covers both kinds of credential, and Contact Center implementations often use OAuth credentials together with flow/campaign keys. Both the warning and the observation about mixed credentials come from the environment variable reference in the contact-center skill of the Zoom plugin, found at `partner-built/zoom-plugin` in Anthropic's knowledge-work-plugins GitHub repository.